**A child organization's Analytics API key**

Each child organization's Analytics API key is the credential to use when a Usage and Cost Analytics API report groups or filters by project tag across a parent and child setup. The parent organization's key doesn't work for this: the request ends in a `400` error whether it groups by the tag or filters by it. Reporting by project tag is a beta feature with the header `analytics-usage-cost-2026-08-24`.